`discord-feedback-poll-design` is one of the skills in Discord Messages Skills by Automations.app, a plugin in the Claude marketplace. It designs neutral Discord community feedback prompts, poll questions and interpretable follow-ups. According to the Automations.app listing, it does this without coercion, identity collection or fake engagement. The skill is instruction-only, and the plugin has no account connection.